The Plugins API has two code patterns that became unreliable with a January 7, 2027 change, which was reaching organizations gradually. One pattern assumes that the newest version of a plugin is the served version. The other looks in the plugin's scan result for failed updates. Both need updating, because a Git-synced update to a member-owned plugin can now wait for its content scan while the member stays on the version they already have.